The security manager at a logistics company is asked in a leadership meeting whether the safest course is simply to ban AI tools on the company network. He suspects that a ban is the wrong role for his team, but he needs a clear alternative to propose.

Anthropic takes a position on this question in the description of its on-demand webinar "Enterprise Readiness: A CISO's Guide to Deploying Claude." The company argues: "The best security teams don't block AI. They lead the rollout, with full visibility into who uses it, what data it touches, and what agents can do."

That claim gives the manager three things his team would need to see: which people use the AI, which data it touches, and which actions agents are able to take. In Anthropic's view, the security team's job is to lead the deployment while keeping all three in sight.